**Overriding the region-derived profile prefix in Claude Code on Amazon Bedrock**

Claude Code normally derives the prefix of its default inference profile IDs from your AWS region. You can ask it to try a different prefix first, choosing among six values: `us`, `eu`, `apac`, `jp`, `au` or `global`. Your choice is still only preferred, never guaranteed. An unrecognized value sends Claude Code back to the region's own prefix, and AWS GovCloud regions stay on `us-gov.` regardless, since nothing else routes inside that partition. The environment variable that carries the choice is `ANTHROPIC_BEDROCK_REGION_PREFIX`.